A technician's first trajectory plot looks like tangled yarn: lines point every way, and nothing lines up with the marker genes his lab trusts. He wonders whether he broke something or whether the tissue simply has no story to tell.

Both are possible. The veloVI reference in the scvi-tools skill of Anthropic's bio-research plugin describes a poor RNA velocity signal as random or chaotic streamlines together with no correlation with known markers. It says this pattern may indicate one of three things: insufficient unspliced reads, cells at steady state, or technical issues. The first matters because velocity depends on unspliced RNA, the newly transcribed form that still contains introns; its ratio to spliced RNA indicates whether a gene is being upregulated or downregulated. These causes are offered as possibilities, so the technician still has to work out which one applies to his sample.